**Q: I'm new to this plugin. If the morning plant pulse has no saved history to look back on, I assume it simply leaves out the week-over-week comparison. Is that right?**

Yes. The `morning-plant-pulse` skill in Claude for Manufacturing stores one day record per production day, and the week-over-week movers come from those stored records. When no stored day records are available, the skill tells Claude to skip week-over-week rather than show it empty. The trend panel of the site's Operations Command Center dashboard then says there is no history yet. On a first run, the skill has Claude back-fill whatever days the exports fully cover, and the no-history message applies when there is nothing to back-fill.